**A small plugin that still won't upload**

A platform developer named Oluwaseun built a compact plugin with hooks and tried to upload it in Claude Desktop on third-party (3P). It was far below any size limit, yet the app refused it.

Skill scanning was on, and in Claude Desktop 20.10192.0 or later this security check also governs what uploaded plugins may contain. The app doesn't save a plugin that has any of these:

* A file of an unknown kind that isn't UTF-8 text
* A `.zip` file inside the upload
* A `.git` folder
* A file that the scan doesn't read, if `plugin.json` names it as something that Claude Code loads, such as hooks

Oluwaseun reads the reason the app gives, then compares the files named in `plugin.json` with that last rule. He also clears out any nested `.zip` file or `.git` folder before uploading again.